**`between_tools` still produces thinking blocks**

`thinking: {"type": "between_tools"}` stops Claude Sonnet 5.5 from thinking before it responds, but it doesn't remove thinking blocks from Claude API responses altogether. During tool use, the model writes short updates between tool calls, and those updates are returned as thinking blocks. Response-handling code for Claude Sonnet 5.5 should therefore be ready for that block type. The setting is sent at `high` effort or below, and no other model accepts it.